An MCP server that already asks users for structured data, such as a GitHub username, finds its form request almost untouched by the arrival of URL elicitation. The `message` and `requestedSchema` params stay as they were, and one new param labels the request as a form:

```json
{"jsonrpc": "2.0", "id": 1, "method": "elicitation/create", "params": {"mode": "form", "message": "Please provide your GitHub username", "requestedSchema": {"type": "object", "properties": {"name": {"type": "string"}}, "required": ["name"]}}}
```

That single addition is the `mode` field of `elicitation/create`, defined in Model Context Protocol proposal SEP-1036. Created on 2025-07-22, the proposal is a Final historical record that omits subsequent protocol changes.